**Writing an on-call runbook for Managed Agents on our own hosts. What are the steps for "custom tool call stuck, no result"?**

For a Claude Managed Agents (beta) session on a self-hosted sandbox, start with the session's state:

1. Check whether the session is `idle` with a `requires_action` stop reason.
2. If it is, see whether the call is waiting for your tool confirmation.
3. Then verify that some worker or client actually serves that custom tool.

One lookalike deserves a line in the runbook. If the session went `idle` with `requires_action` and no error event shortly after a worker claimed it, the worker may have failed to mount a memory store. The worker writes that failure to its log, so look there.